**Exercise: rank three findings from a support-bot capture**

A support bot calls Claude Fable 5.2 through the Claude API. That model has preserved thinking: each `thinking` block is bound to the system prompt, tools and messages before it, so editing an earlier turn invalidates the reasoning after the edit. A preserved-thinking migration, the process of finding and fixing such edits, produced these illustrative findings:

- A: the system prompt is re-rendered, which touches 12 conversations, breaks first at turn 2 and costs 140 turns of reasoning.
- B: old tool results are trimmed later, which touches 30 conversations, breaks first at turn 18 and costs 60 turns.
- C: eight conversations were routed to a model that cannot read their thinking.

*Task.* Order the causes table, and say what each row still lacks.

*Answer.* A comes before B. All three numbers belong in the row (conversations affected, first-break turn, reasoning lost in turns), but reasoning lost decides the order, so B's larger conversation count does not lift it. Both rows still need four descriptive columns: the pattern, the site in the code written as file:line, the traffic class, and whether the edit is deliberate.

C gets no row. A conversation sent to a model unable to read its thinking yields `model_binding_mismatch`, which comes from a separate model check. The report gives it a heading of its own, "Reasoning lost by routing", with the turns affected and the recommended routing decision.

*Follow-up.* What must precede the table? The baseline does. It gives the share of conversations with a break, the first-break turn as both a median and a range, and how much replayed thinking the tested slice of traffic covers.